**Briefing: a draft notice on faster MCP session setup in Claude.ai**

Anthropic's GitHub repository anthropics/claude-ai-mcp is the communication hub for MCP (Model Context Protocol) integration in Claude.ai. Its drafts folder holds a file, `drafts/announcement-session-changes.md`, that contains an announcement titled "Reduced MCP session initialization overhead".

*Status of the text.* The announcement is marked "Draft - needs comms review". Its statements are therefore those of a draft that was still awaiting that review.

*What changed, according to the draft.* Anthropic wrote that it had cut the number of initialization handshakes that take place when Claude.ai connects to an MCP server. The summary line reads: "We've reduced the number of initialization handshakes when connecting to MCP servers."

*The stated effect.* The draft says that Claude.ai now makes fewer round-trips while it sets up an MCP session, and that connection times for MCP servers are faster as a result. It gives no figure for the number of handshakes removed or for the time saved.

*Classification and follow-up.* The announcement's type is listed as Improvement. Under its "Action Required" heading, it says: "No action required. This is a performance improvement."

*Where the topic fits.* Session Management is one of the areas that the repository covers, and the README describes it as initialization, reconnection and lifecycle behavior. Session setup with fewer handshakes falls under the first of these, initialization.